**I'm writing a handler for path conflicts in the Managed Agents Memories API. I assume I should read the structured fields and not parse the error message?**

Right. For a `memory_path_conflict_error` in the beta Memories API for Claude Managed Agents, code should use `conflicting_path` and `conflicting_memory_id` instead of `message`. This is the HTTP 409 error for creating or renaming a memory onto a path that is in use or overlaps another memory's path.

`conflicting_path` holds the path that blocked the write. It isn't always the path you sent: it can be the requested path, or the path of a memory that is an ancestor or descendant of it. All three fields, `message` included, are optional strings.